Hobbyists ask an aquarium shop's C# assistant about one 80-page fish-care handbook, and the backend repacks the whole PDF into every request. The developer would rather send it once and refer back to it.

Claude's Files API does that. `client.Files.Upload` returns a `FileMetadata` object, and its `ID` identifies the stored file. A Messages request points at the file by placing that value in `FileDocumentSource.FileID`, inside a `DocumentBlockParam`, the content block for documents.

```csharp
FileMetadata meta = await client.Files.Upload(new FileUploadParams
{
    File = new BinaryContent
    {
        Stream = File.OpenRead("handbook.pdf"),
        FileName = "handbook.pdf",
        ContentType = new("application/pdf"),
    },
});

var handbook = new DocumentBlockParam { Source = new FileDocumentSource { FileID = meta.ID } };
```

The block then goes into the `Content` list of a user message. The Files API is out of beta, so `client.Files` takes no beta header, provided the Anthropic C# SDK is 12.41.0 or later.